**Split review: human sample plus programmatic checks**

Split review handles an eval input set for a Claude-powered app that has outgrown what one person will read. The work divides in two. The app's owner reads a stratified sample, meaning cases drawn from each group in the set, while programmatic checks run over the cases that the owner does not see. It applies to big sets, well past a hundred inputs. For a set of ordinary first-eval size, the owner is shown and skims all of the inputs.